A solo consultant wants to receive Zoom events in a serverless function on AWS and to test it on her laptop first. The rivet-sdk skill of the partner-built Zoom plugin, in anthropics/knowledge-work-plugins, describes this as the AWS Lambda event receiver deployment. It combines a product-specific Rivet client with `AwsLambdaReceiver`.

First, she instantiates the client with this option, where the arguments are elided:

```js
receiver: new AwsLambdaReceiver(...)
```

Second, she exports a Lambda handler that delegates to the handler obtained from this call:

```js
await client.start()
```

Third, she uses API Gateway or serverless-offline for local parity, so that local runs match the deployed setup. The client is whichever Rivet module fits her Zoom product; the receiver is the part that is specific to Lambda.